**The absolute path of a skills folder**

A folder of skills available to a Managed Agents agent on Amazon Bedrock can be described by its absolute path alone. In Terraform, that value is a read-only string named `path`, and it is the sole field of its parent object. The parent is `skills.sandbox_path`, found in the `anthropic_beta_bedrock_agent` data source that ships with the public-beta Anthropic Terraform provider.

```
skills.sandbox_path
  path  (String)
```